An engineer who returns to modify a deployed Claude Enterprise MCP tunnel stack will need to know exactly which Helm chart was installed. That holds for every later change, so the information should be saved right after deployment, next to `values.yaml`. Two items identify the chart and belong in that record: its version and its digest.